**`OTEL_LOG_USER_PROMPTS`, `OTEL_LOG_TOOL_DETAILS` and `OTEL_LOG_TOOL_CONTENT`**

These three environment variables add content to the OpenTelemetry spans that Claude Code's beta tracing exports. `OTEL_LOG_USER_PROMPTS=1` includes user prompt text, `OTEL_LOG_TOOL_DETAILS=1` includes tool input details, and `OTEL_LOG_TOOL_CONTENT=1` includes tool content. When they aren't set, Claude Code redacts all three kinds of data from its spans, since redaction is the default.

```bash
export OTEL_LOG_USER_PROMPTS=1
export OTEL_LOG_TOOL_DETAILS=1
export OTEL_LOG_TOOL_CONTENT=1
```